**Q: Am I right that the bio-research plugin's `transfer_labels` pipeline trains a plain scVI model on the reference first and only then turns it into scANVI?**

That's correct. In the label transfer reference of the scvi-tools skill, in Anthropic's knowledge-work-plugins repository, `transfer_labels` trains scVI on the reference with 30 latent dimensions for up to 200 epochs. It then builds scANVI from that model, taking labels from the column named by `cell_type_key` and using "Unknown" as the unlabeled category. scANVI trains for at most 50 epochs.

```python
scvi.model.SCVI.setup_anndata(adata_ref, layer="counts", batch_key=batch_key)
scvi_ref = scvi.model.SCVI(adata_ref, n_latent=30)
scvi_ref.train(max_epochs=200)

scanvi_ref = scvi.model.SCANVI.from_scvi_model(
    scvi_ref,
    labels_key=cell_type_key,
    unlabeled_category="Unknown"
)
scanvi_ref.train(max_epochs=50)
```